Tom has just been asked to get his marketing team started with Claude. The team's information is spread across four tools, and he doesn't know which to hook up first.

What he needs are connectors, each of which gives Claude access to a tool the team already uses. The Claude Academy setup for marketing teams recommends this order:

- **First, HubSpot and Amplitude.** HubSpot supplies email results and campaign data for a launch readout. Amplitude supplies sign-ups and product numbers.
- **Then Google Drive.** It holds past launch decks, published posts and the team's metric definitions.

A Canva connector is available too, for designs and templates the team keeps in Canva. If Tom's colleagues rely on other tools, he can browse all marketing connectors. In every connected tool, Claude works through his account and has the same access he has.